For a year, a satellite-imaging firm's internal log-triage tool has run in a workspace set to **Legacy ZDR** (Legacy Zero Data Retention), with no bucket ever attached. Its maintainer is moving that workspace to Enterprise Frontier Safeguards (EFS), a Claude Platform beta, and reads a warning: until the bucket selection takes effect, Sealed Safety Data (encrypted prompts, responses, and model reasoning) might go to Anthropic-managed storage.

This workspace falls under the exception to that warning. When an existing **Legacy ZDR** workspace gets its first bucket under **Sealed Safety Data storage** while EFS is being turned on, Anthropic retains no more of its data during the wait than it did on Legacy ZDR.

The exception is narrow. If the maintainer created a fresh workspace for EFS, the general warning would apply to it, even though the organization has a Legacy ZDR arrangement.